Once prompt caching is active on the Claude API, a prompt's tokens are split across three counters, and no single one gives the full size. Some tokens are written to cache, some are served from it, and the leftover is billed at full price. Adding the counters recovers the real figure:

```text
input_tokens + cache_creation_input_tokens + cache_read_input_tokens
```

The leftover portion is `usage.input_tokens`, which explains why reading that field in isolation understates a cached prompt.